Untrusted input data should never be used to fill in undocumented request parameters in the Anthropic Python SDK. The reason is name collision: whatever is supplied as an extra replaces a documented parameter that shares its name, which is a security concern. With trusted data, a developer can add a header, a body field or a query parameter that is absent from the SDK's typed method signature. The options that do so are `extra_headers`, `extra_body` and `extra_query`, respectively.